**Two cell-count thresholds for choosing an scVI architecture**

Below 10k cells and above 100k cells are the two dataset sizes that call for different scVI settings. A dataset with fewer than 10k cells fits the smaller configuration `scvi.model.SCVI(adata, n_latent=10, n_layers=1, dropout_rate=0.2)`. One with more than 100k cells can take the larger `scvi.model.SCVI(adata, n_latent=30, n_layers=2)`, where `n_latent` sets the latent dimensions and `n_layers` the number of layers. This sizing advice, offered as a remedy when training fails to converge, comes from the troubleshooting guide of the scvi-tools skill in Anthropic's Bio-Research plugin, hosted in anthropics/knowledge-work-plugins.